An agronomist has a design for a crop-planning service and suspects it rests on a few beliefs he has never examined. He wants to find them before anything gets built. Anthropic's Founder's Playbook includes an exercise for this in its Idea stage chapter. He presents his solution concept to Claude and asks it to identify the three assumptions the design depends on most heavily. Two further questions follow: what would have to be true for each assumption to hold, and what the consequences are if any one of them doesn't. The exercise belongs to the step where a founder challenges the final solution concept, which the guide places before building a lightweight prototype with Claude Code.